**Shouldn't successful hillclimb reps have `status: "ok"`? My parser finds no status on most of them, and empty scores on the rest.**

That pattern matches the hillclimb state schema (v2). A `RepResult`, the record of one repetition of an example, includes `status` only when the rep is not 'ok'. A missing `status` marks a normal rep. When the field is present, with a value such as `'truncated'`, `scores` is the empty object `{}`.

```json
[
  { "rep": 0, "scores": { "correct": 1 } },
  { "rep": 1, "status": "truncated", "scores": {} }
]
```

Have your parser test for the presence of `status` and expect no metric values on those reps. Truncated rows count toward the variant's `errors` field, which the report shows as a "WARNING N not scored" badge and keeps out of the means.